Every time Dana changes her support bot's document search, she rereads dozens of its answers by hand and decides by feel whether things improved. She wants a score that a script can compute, along with reasons she can audit.

The end-to-end evaluation in the Claude Cookbook's retrieval augmented generation guide (July 2, 2024) shows a pattern for this. A judge model compares each Generated Answer, written by the system under test, with a Correct Answer, the reference. In the recorded run the judge was Claude 3.5 Sonnet. It returned reasoning in `<explanation>` tags and a true or false verdict in `<is_correct>` tags:

```
<explanation>The Generated Answer is correct. ...</explanation>
<is_correct>true</is_correct>
```

Dana's script can count the verdicts for accuracy while she reads the explanations for failures. A full run takes a while and may hit rate limits, depending on usage tier.